Wedding photographers hand a cleanup agent years of image folders to sort, rename, and deduplicate. The developer wants it to work uninterrupted but never erase originals without a word, so he has been writing out every situation that should trigger a question. The list keeps missing cases.

With Claude Fable 5 running the workflow, a short checkpoint instruction is enough, and listing each case isn't needed. A checkpoint is a moment when the model stops for the user. This wording limits stops to places where the person is genuinely required:

```text
Pause for the user only when the work genuinely requires them: a destructive or irreversible action, a real scope change, or input that only they can provide. If you hit one of these, ask and end the turn, rather than ending on a promise.
```

Deleting duplicates counts as destructive, and naming an unlabeled event needs input that only the photographer has. In either case the prompt directs Claude Fable 5 to ask its question and end the turn.